**Counting who can actually get in**

An engineering manager at a camping-gear rental site asks for a list of everything able to call the Claude API on the company's behalf. The developer expects one entry, an ECS task that answers gear questions, until he reads the access rule:

```json
"subject_prefix": "arn:aws:iam::123456789012:role/*"
```

This line belongs to a Workload Identity Federation (WIF) rule, which decides whose AWS-signed identity tokens can be exchanged for a federated Anthropic token. With the wildcard directly after `role/`, it matches every IAM role in account `123456789012`. The true list is therefore every principal that can assume any of those roles.

To reduce the list to the ECS task's role, set `subject_prefix` to the full ARN in the form `arn:aws:iam::<account>:role/<role-name>`, with no trailing `*`.